**When a repo's `crossSessionInbound` value is overridden in Claude Code**

*I committed `"crossSessionInbound": "refuse"` to `.claude/settings.json` so our sessions drop messages from other sessions. Can a teammate's setup undo that?*

It can. In Claude Code, that stricter value in the shared `.claude/settings.json` applies unless the key is also set by one of three sources:

- the `--settings` flag
- a `.claude/settings.local.json` that git isn't tracking
- managed settings, apart from the user-writable Windows HKCU registry

One special case involves the untracked local file: when it says `accept`, Claude Code ignores the key in both project files, the shared one and the local one. User settings in `~/.claude/settings.json` are not among the three. These overrides date from v2.1.361; earlier versions let no other source loosen the shared file's `hold` or `refuse`.